Five pieces of information appear in every reminder about an overdue invoice: which invoice or invoices it concerns (by number), how much is due in total, the original due date, how many days overdue the payment is, and a payment link or instructions. Each message also carries exactly one call to action, and a second is never added. Neither requirement changes with the tone of the email. Both come from the body structure rules of invoice-chase, a skill in Anthropic's Small Business plugin.